A real estate listing writer reuses a long cached conversation about each property. A small router picks the reasoning mode per message: off for "shorten this headline", on for "compare these three pricing strategies". The developer then finds that cache hits have dropped.

The router is the cause. On the Claude API, the `thinking` field has a `type` that governs whether Claude reasons before answering. Changing that type between requests makes cached messages miss the prompt cache. Alternating between these Python values is such a change (`"disabled"` works only on models that accept it):

```python
thinking={"type": "adaptive"}
thinking={"type": "disabled"}
```

Keeping one type for the whole conversation avoids that miss. With `"adaptive"`, Claude already thinks little or not at all about simple requests and at length about tricky ones. For a single hard or routine turn, thinking can be steered from the prompt.